For a database console that turns plain questions into long SQL migration scripts, the wait before the first line appears feels like a hang. Its author assumes that seeing tool arguments early means adopting a different API.

The existing Messages API calls are enough. Fine-grained tool streaming, which passes along a tool's input as Claude writes it with no server-side buffering or JSON validation, has the status Available on the Messages API for all models. The fragments come through the same streaming events as standard tool use. In the Python SDK:

```python
with client.messages.stream(
    model="claude-opus-5-6",
    max_tokens=1024,
    tools=[{
        "name": "run_migration",
        "description": "Run a SQL migration",
        "eager_input_streaming": True,
        "input_schema": {
            "type": "object",
            "properties": {"sql": {"type": "string"}},
            "required": ["sql"],
        },
    }],
    messages=[{"role": "user", "content": "Add an orders table"}],
) as stream:
    for event in stream:
        if event.type == "content_block_delta" and event.delta.type == "input_json_delta":
            print(event.delta.partial_json, end="")
```

The assembled string may not parse, so it must be checked before the tool runs.